**We reach Claude through cloud providers. I've heard Anthropic's Rust SDK works with Bedrock and Foundry as well as the direct API. Is that accurate?**

Yes. According to Anthropic's December 16, 2026 announcement, the Rust SDK for the Claude API works with Amazon Bedrock and Microsoft Foundry in addition to the Claude API itself. Two more platforms are covered as well: Claude Platform on AWS and Claude Models on Google Cloud. For Google Cloud, the Rust SDK works with both the Anthropic managed and the Google managed versions. Keep in mind that the SDK was released as a public beta.